**Troubleshooting: a Claude Code skill starts at the wrong time or runs differently than expected**

Each entry points to a field in the YAML frontmatter of the skill's `SKILL.md`.

*The skill is missing from the `/` menu, and typing `/name` does nothing.* Look for `user-invocable: false`. It reserves the skill for Claude and is intended for background knowledge that users shouldn't call directly. Removing it restores the default, `true`.

*Claude never picks the skill, a subagent doesn't have it preloaded, or a session-scoped scheduled task with the skill as its prompt doesn't run it.* All three follow from `disable-model-invocation: true`, which is meant for workflows you launch by hand with `/name`. The default is `false`.

*Claude applies the skill to the wrong requests.* Check `description`, the one recommended field, which Claude uses to decide when the skill applies. If it is absent, the first non-empty line of the Markdown content takes its place, and that line may say little about when to use the skill.

*The menu shows a folder name.* The optional `name` field is unset, so the command name fell back to the directory name.

*The `model` field seems ignored.* It takes `/model` values or `inherit` (the active model) and sets the model for the turn in which you run the skill with `/name`. If Claude ran the skill, the session model stays in place, and plan mode, auto mode or model restrictions can have the same result. When `context: fork` runs the skill in a forked subagent, the value is that subagent's per-invocation model.

*`` !`command` `` or ` ```! ` blocks run in an unexpected shell.* The `shell` default is `bash`, but Windows without Git Bash defaults to `powershell`. Setting `shell: powershell` uses PowerShell when the PowerShell tool is enabled.